A pharmacy chain's store-helper agent runs on Claude Managed Agents. A nightly job overwrites its configuration from Git, and regional managers edit it in a web form. The developer wants the nightly job always to win, while a manager saving a stale form should be stopped.

One field gives both behaviors. On July 22, 2026, `version` became optional when updating an agent:

| Update request | Result |
|---|---|
| omits `version` | applied unconditionally |
| includes `version` | optimistic concurrency; a mismatch returns a 409 error |

Optimistic concurrency means that the update goes through only if the supplied version still matches the agent's. The nightly job leaves `version` out. The web form sends the version that it loaded, and on a 409 it reloads the agent and asks the manager to retry. An unconditional update makes no such check, so it gives no 409 warning about intervening edits.